**Onboarding several vendors when the work spans files and a web portal**

A procurement team bringing on several vendors at once has work in two places. Templates, vendor documents and a tracker spreadsheet live on the computer, while intake forms live in a web-based procurement portal. Claude can cover both in a single session: drafting NDAs (non-disclosure agreements) and MSAs (Master Service Agreements) from the templates, updating the tracker, and completing the portal forms by way of Claude in Chrome. The Claude workspace that joins local file work and browser work this way is Cowork.